**Setup scripts for extra packages in Claude Code cloud sessions**

A setup script is the way to add packages that a Claude Code cloud session doesn't have pre-installed. It belongs to the cloud environment and runs before Claude Code launches. You can also ask Claude to install a package in the middle of a session, but an install made that way doesn't carry over to other sessions.